**Delegating attestations without handing over the off switch**

*Our IT lead should handle attestations in claude.ai's Security Center, but I don't want him able to disable the page. As far as I know it's Owner or nothing. Correct?*

No, a custom role covers this case. Under **Organization settings**, open the Roles settings page (claude.ai/admin-settings/roles), where custom roles are set up and assigned to groups. On the role's **Admin permissions** tab, set the **Security posture** row to **Can manage**, and assign the role to his group. He can then see the Security posture page, attest, and clear attestations, but he cannot turn the page off or on.

His role type on the Members page must be **Custom**. The **Security posture** row is not available on a HIPAA-ready Enterprise plan. **Can manage** also lets him read, replace, and delete other members' comments.